When you build a client for the Claude Enterprise Analytics API, each call has to state an API version. That holds for a single lookup of user activity and equally for every page of a paginated cost report. Setting the value once in shared request code covers all of these calls. The version travels in an HTTP header, and the name of that header is `anthropic-version`.